An IT administrator, Lena, is asked by the head of sales to approve a new Claude connector for call intelligence. Before she says yes, she wants a plain inventory of the actions it exposes, so she can tell the sales team what it can reach.

The Attention connector for Claude provides ten tools:

```
search_calls
get_call_details
ask_attention
create_snippet
get_org_overview
get_scorecards
list_teams
get_team
get_team_members
list_reps
```

Attention is the Claude marketplace connector for searching, analyzing and acting on sales conversations, and its listing says users reach its capabilities through natural language. Lena can hand the list to the head of sales as the full set of tools Attention lists, from search_calls through list_reps.